**Scenario: one webhook secret leaks at an MCP events gateway**

A gateway receives webhooks for many tenants from servers that implement SEP-3415 (MCP Events Extension, created 2026-10-05, Final). One signing secret is exposed. The walkthrough follows the design as accepted.

*What the secret protects.* Each delivery carries an HMAC signature in the Standard Webhooks `v1,` form, and the receiver verifies it before processing. This check is what rejects forged or spoofed events.

*How far the leak reaches.* Secrets are per subscription, so the blast radius is limited to the subscription that used the exposed value.

*Recovery.* The client that owns the subscription drives rotation. A dual-sign grace window covers the switch from the old secret to the new one.

*Could another tenant rotate it?* Webhook mode accepts only an authenticated principal, and `principal` is part of the subscription identity `(principal, delivery.url, name, arguments)`. Learning the derived `id` does not help an attacker unsubscribe or rotate, since that value is a routing handle and not a capability.

*What about the network path?* TLS is required so that neither payloads nor `delivery.secret` can be read in transit. Callback URLs must use `https`, and the server rejects a subscribe request that names anything else.

*Additional defence.* HMAC cannot show which server sent a delivery, because the secret is shared with the endpoint. Optional asymmetric signing, marked `v1a,`, addresses server impersonation: the public key is anchored to the server's trusted origin, which lets the gateway allowlist known servers. It also acts as defence in depth when a shared secret leaks, provided the server has chosen to offer it.